The MCP result storage ceiling in self-hosted Claude Managed Agents is 8 MiB. That figure is the most your server stores of a result returned by a tool on a Model Context Protocol (MCP) server. Two caveats come with it. A stored result can still be shortened, so the model might read just part of it, and a response above 8 MiB is refused with an error. Lowering `mcp.max_result_bytes` brings the stored amount down.